Sourcegraph, a code intelligence company, is the subject of a Claude Enterprise case study from Anthropic titled "Sourcegraph streamlines product and community insights with Claude." The study says the company used Claude for Work to turn community feedback into actionable insights for its product team. It lists three results: community feedback analysis was accelerated, the product team became more responsive to user needs, and competitor sentiment analysis was simplified.